**Allow admins to access this settings page from any IP address** is a Claude Console checkbox, and its claude.ai counterpart is **Allow owners to access this settings page from any IP address**. With it selected, an admin (in claude.ai, an owner) can repair the organization's IP allowlist from anywhere. Anthropic recommends it as protection against lockout under IP allowlisting (beta). The tradeoff is that an attacker who compromises an admin's or owner's session could change the list from a remote location.